The Messages API is the only Claude Platform product where thinking, the reasoning Claude does before answering, can be switched off. A request does it by setting `thinking.type` to whichever value the chosen model accepts, such as `"disabled"` for Claude Haiku 5.5. Managed Agents offers no equivalent, because thinking there is always on. The control left to an agent developer is effort, which is lowered on the agent's model.